A tolerance on a customer's request for quote can reach an estimator in four ways: printed against the feature on the drawing, carried over from the drawing's general tolerance note, written in the RFQ text or a written spec with no drawing behind it, or present but illegible. The claude-for-manufacturing plugin's intake form, passed from `customer-inquiry-intake` to `quote-build`, labels these cases `printed_callout`, `general_note`, `from_text` and `unreadable_flagged` in that order. Each entry in a line item's `specs` list holds one of these labels, in the field called `reading_basis`.